**Who pays when our key goes out on a customer's request?**

*I assumed Anthropic would charge whoever `anthropic-user-profile-id` names, since we always send it.*

That assumption is wrong. In Linked billing (Claude Platform OAuth, beta), a request meant for a customer can leave with your API key when `ANTHROPIC_API_KEY` is set beside the customer's OAuth access token. If that request has the `anthropic-user-profile-id` header alone, Anthropic bills you, the app operator. The same is true if it has neither the header nor `bill_to: "user_profile"`.

For a different outcome, send the header together with `billing_policy` containing `bill_to: "user_profile"` and the `user-profiles-billing-2026-10-01` beta header. A request that goes out with the key then fails or bills the customer the header names.